**What exactly is the Consensus thing I saw in the Claude marketplace?**

Consensus is a connector, listed in the Claude marketplace under the tagline "Explore scientific research." Its job is to connect Claude to peer-reviewed scientific literature. With it, you can ask Claude a research question in plain language, and Consensus looks through academic papers and returns the most relevant studies, so the answer can cite the research behind it. The marketplace listing includes an "Add to Claude" button, and each paper used as a source comes with a link to it on consensus.app.